A theater company's client already answers calls to its own props-inventory function. Then the team connects an MCP server for its rehearsal calendar, requires confirmation for those tools, and finds that no prompt ever reaches the stage manager.

In Claude Managed Agents (beta), the event type depends on the kind of tool. Custom tools, which the client runs, produce `agent.custom_tool_use`. Built-in tools produce `agent.tool_use`, and MCP tools produce `agent.mcp_tool_use`. When a built-in or MCP call asks for confirmation, its `evaluated_permission` is `ask`, and a client with only the custom-tool branch never answers it.

Add a branch for both event types that checks for `ask`, shows the call to the stage manager, and answers with that person's decision. Don't let the branch allow every call, because the `always_ask` permission policy would then behave like `always_allow`.